A profile created through `/v1/user_profiles` gives one end customer a separate identity on the Claude API. Platforms, gateways and resellers of API access register each customer a single time and then attribute that customer's requests to the profile. With attribution in place, a safety enforcement action can apply to the one customer involved instead of the whole organization that owns the account. Attribution works per request, so a call sent without a profile is not attributed to any customer.